**400 error naming an unresolved server tool. What did I break?**

*Claude API turn had my `get_weather` call plus a web search with no result yet. I returned the weather result and appended a short text instruction, as I always do.*

The appended text is the cause. When a response contains a client `tool_use` block and a `server_tool_use` block without a result, your `user` message must hold only the client tools' `tool_result` blocks:

```json
{
  "role": "user",
  "content": [
    {
      "type": "tool_result",
      "tool_use_id": "toolu_01A09q90qw90lq917835lq9",
      "content": "15 degrees"
    }
  ]
}
```

The request must also keep the same `tools` array. Text after the results ends the turn early, and for a server tool that Claude called directly, the request then fails with the 400 you saw. Trailing text is correct when the assistant turn called only client tools.